Kenji, a DevOps engineer, wants Claude to run as a step on the company's own build infrastructure. A friend at another company said it took one slash command, `/install-github-app`. Kenji's repositories are on a GitHub instance his company hosts, and he wants to know whether the same shortcut applies.

The feature that fits is Claude Code GitHub Actions, which is the way to run Claude in your own CI infrastructure. It is supported on GitHub Enterprise Server (GHES), where Claude Code support is available for Team and Enterprise plans.

His friend's shortcut does not carry over. The `/install-github-app` command works with github.com only. On GHES, GitHub Actions requires manual workflow setup, so Kenji has to set up the workflow himself instead of relying on that command.